An in-house counsel splits her week between vendor contracts and corporate deals. Her department already pays for several legal tools, and she wants to know which of Anthropic's plugins come set up to reach them.

Claude for Legal plugins each ship a default `.mcp.json` file listing their connectors, the MCP servers that link Claude to outside systems. CONNECTORS.md in the anthropics/claude-for-legal repository gives these pairings:

- **Definely** and **iManage**: commercial-legal and corporate-legal
- **TopCounsel**: commercial-legal, corporate-legal and litigation-legal
- **Solve Intelligence**: corporate-legal and ip-legal

All four ship with corporate-legal. The commercial-legal plugin has Definely, iManage and TopCounsel but not Solve Intelligence. Of this group, litigation-legal includes only TopCounsel and ip-legal includes only Solve Intelligence. Each plugin directory's `.mcp.json` is the authoritative list if she wants to double-check.